Lucía's script sends code snippets to Claude for review, and she wants blunt, short feedback rather than a chatty walkthrough. Her workaround has been to paste "be brief, act like a senior engineer" at the top of every message.

The Claude API has a dedicated place for this: the system prompt, which shapes Claude's persona and behavior. In a `messages.create` call it is passed as a top-level `system` parameter, next to `model`, `max_tokens` and `messages`. Lucía states the persona she wants there and leaves the user message for the code itself. In the Anthropic TypeScript SDK:

```typescript
import Anthropic from "@anthropic-ai/sdk";

const client = new Anthropic();

const response = await client.messages.create({
  model: "claude-sonnet-5",
  max_tokens: 2048,
  system: "You are a terse senior code reviewer. Give feedback in one paragraph.",
  messages: [
    { role: "user", content: "Review this code:\nfunction add(a, b) { return a - b; }" },
  ],
});
```